A network administrator has written and applied his policies for the agent namespace, yet one preflight check keeps failing however he edits them.

His policies are not the cause. In this version of `cma-dispatcher`, which gives each CMA session a Kubernetes sandbox pod, the check for network policy enforcement is not implemented. It fails with a sentence saying so, unless `-skip-network-probe` turns the failure into a warning. The flag tests nothing, so he has to verify enforcement by hand from a sandbox pod:

- It cannot reach another sandbox pod.
- It cannot reach `169.254.169.254`.
- It cannot reach the cluster's API server.
- It can reach the dispatcher at the `-service-host` value.

This applies on both the claim path and the direct path.